**Supported features on Google Cloud (Google managed)**

Claude Models on Google Cloud (Google managed) supports the Messages API, prompt caching, thinking, tool use, citations and structured outputs. It also supports Resumable Messages, which is in beta, and fast mode, which is limited to supported models. This list is not exhaustive. Anthropic's Features overview lists every feature, and each feature's page shows whether this Google-operated offering supports it.